# Code review: reading the direction of a Cowork change

This Python helper labels Cowork activities taken from the `data` array of the Claude API's `GET /v1/compliance/activities` response.

```python
def direction(activity):
    return "on" if activity.get("current_value") else "off"
```

**Finding 1: most of the inputs have no `current_value`.** The activities for Cowork's "Act without asking" mode, its "Auto" permission mode and its browser pane carry only `type`, `actor`, `id`, `created_at`, `organization_id` and `organization_uuid`. Neither `previous_value` nor `current_value` exists on them, so the helper reports "off" for every one.

That mislabels real changes. `org_cowork_act_without_asking_mode_enabled` means members may now let Claude act without asking for approval, and `org_cowork_auto_mode_enabled` means members may let Claude approve its own actions after a safety check. Both would print as "off", the same as `org_cowork_act_without_asking_mode_disabled` and `org_cowork_auto_mode_disabled`, which record that members can no longer use those modes.

**Finding 2: where the field exists, it can be empty.** `org_cowork_agent_enabled` and `org_cowork_agent_disabled` (`OrgCoworkAgentEnabled`, `OrgCoworkAgentDisabled`) record that the organization's Cowork Agent was enabled or disabled. They do define `previous_value` and `current_value`, but both are optional and may be a boolean or null. A missing or null value on an enabled activity would also come out as "off".

**Suggested fix:** take the direction from the type name, and treat the value fields as extra detail.

```python
def direction(activity):
    kind = activity.get("type", "")
    if kind.endswith("_enabled"):
        return "on"
    if kind.endswith("_disabled"):
        return "off"
    return None
```

For the Cowork Agent pair, print `previous_value` and `current_value` beside the label only when they are not `None`.